An IAM role on Claude Models on Google Cloud (Anthropic managed) applies to every workspace in the Google Cloud project. That matters for Agent Skills, the packaged instructions and resources that extend Claude. Although any given Skill belongs to one workspace, the workspace does not limit who can read, use or manage it, since the role reaches across all workspaces in the project. Access is separated by placing Skills in separate Google Cloud projects.